**Q: I've used multi-agent proof setups before. How many independent checks does /math-proof:siege demand, and what if three workers all claim full proofs?**

Two. The audit rule of the math-proof plugin's siege skill applies every round. When a result file gives a complete written proof or refutation of the goal, or of a goal the judge raised away from, and fewer than two verify queries have certified it, the round must include the missing one or two independent verify queries. The refutation of a goal that was raised to is exempt. With several complete proofs, the judge picks the most complete and sends both verify queries against that same chain. A third is added only if it checks something the two do not.